**`terraform untaint` or `terraform state rm`**

Whether a grant actually exists in Google Cloud decides which of two commands repairs one Terraform problem in customer-owned storage setup, a part of Claude Platform's Enterprise Frontier Safeguards (beta). A grant that's present gets `terraform untaint`, given its address. A missing one gets `terraform state rm` with its address, followed by a new apply. Either way, the plan that reported the problem must stay unapplied. You're in this situation when the plan says a grant "is tainted, so must be replaced."